# Arrays, Enums and Unions in SDK Schema Helpers: Ruby and PHP

Structured outputs let a Claude API request specify a JSON schema for the response. Real schemas often need more than plain strings and numbers, and Anthropic's SDKs provide helpers for compound field types.

The Ruby SDK offers three type constructors. `Anthropic::ArrayOf[T]` is a list whose elements have type `T`. `Anthropic::EnumOf[:a, :b]` is a field confined to the listed values. `Anthropic::UnionOf[T1, T2]` accepts either type and appears in the schema as `anyOf`. An enum chooses among values, whereas a union chooses among types.

```ruby
class Finding < Anthropic::BaseModel
  required :severity, Anthropic::EnumOf[:minor, :major]
  required :measure, Anthropic::UnionOf[Float, String]
end

class Report < Anthropic::BaseModel
  required :findings, Anthropic::ArrayOf[Finding], min_items: 1, max_items: 5
end

message = client.messages.create(
  model: Anthropic::Model::CLAUDE_OPUS_5_6,
  max_tokens: 1024,
  messages: [{ role: "user", content: "list common findings in a bicycle inspection" }],
  output_config: { format: Report }
)

message.parsed_output
```

Placement of array limits is the detail to remember in Ruby: `min_items:` and `max_items:` belong to the `required` or `optional` declaration, and `ArrayOf` carries only the element type. Supplying `Report` in `output_config: { format: Report }` requests the structured response from Claude Opus 5.6, and `parsed_output` hands it back as a `Report` object.

The PHP SDK handles lists of nested models differently. The property type is plain `array`, and the element class is given by `itemClass` on the `#[Constrained]` attribute, next to the minimum count. With `Address` as a nested structured output model, the declaration reads:

```php
#[Constrained(itemClass: Address::class, minItems: 1)]
public array $addresses;
```